The roster in a Claude Managed Agents (beta) multiagent session is the list `subagents.predefined_agents` in the agent's `multiagent` block. It names the agents to which the coordinating agent can hand well-scoped tasks: cheaper workers, or specialists that carry their own system prompts and tools. Every roster agent does its work in a session thread of its own, meaning a context-isolated event stream, and the developer can list those threads and stream them. An agent with a roster can have an advisor as well.